**The usual retention value: recording it before setting `0`**

The usual value of `CMA_SANDBOX_WORKSPACE_KEEP` (`.env`) or `dispatcher.retentionDays` (sandbox values files) is noted before a self-hosted Claude Managed Agents restore sets workspace retention to `0`. In a rollback, the old release's files may lack it or hold an older number, so read the newer release's `.env`, or run this for each sandbox chart release:

```
helm get values <release> --namespace <namespace>
```

A temporary `0` left by a pause, rollback, or restore doesn't count; note the value that preceded it. If nothing can be found, note `0`, unless you're sure nobody set one.